**Enriching and looking up companies, people and investors in Claude**

For enriching a company in Claude there is `enrich_company`, and for enriching a person there is `enrich_person`. For lookups, `get_companies_by_id` covers companies, `get_persons_by_id` covers people and `get_investor_by_canonical` covers investors. These five tools, two for enrichment and three for lookup, come from the same Claude marketplace listing on claude.com, which is Harmonic.